**Test customer: ownership and payment conditions**

The test customer stands in for a real customer while a developer builds Linked billing (beta, Claude API). It is a second Claude organization of the developer's own, and having it separate lets the developer check which organization pays for a request. One payment condition applies: the test customer has to pay Anthropic directly. It can do that through invoiced billing or through credit that can pay for these requests.